A newspaper's managing editor asks a newsroom developer, Tomás, to check how the paper's Claude security settings compare with Anthropic's advice. Tomás uses Claude through the paper's Claude Enterprise organization, but he is neither an Owner nor the Primary Owner. He needs to know who can bring up that comparison.

The comparison is in the security center, a page in Organization settings that became available in beta for Claude Enterprise on November 5, 2026. Anthropic names two roles that can open the page: Owners and the Primary Owner. Tomás therefore takes the request to someone at the paper who holds one of those roles. That person opens the security center and sees the security settings for chat, Cowork, and Claude Code, with each control's current value and the recommended value where there is one.